**Pairing session: one Claude tool layer for several clouds**

Two engineers are building a travel assistant that some customers will run on Amazon Bedrock, some on Google Cloud Vertex AI and some on Microsoft Foundry.

**Mina:** Our booking tools use strict tool use. Does that survive the move from the Claude API?

**Theo:** It does. Structured outputs and strict tool use are generally available on the Claude API, Claude Platform on AWS, Bedrock, Vertex AI and Foundry. The exception is a CMEK organization, where Claude Fable and Claude Mythos models don't get them.

**Mina:** The fare lookup is slow, so I wanted it async.

**Theo:** Async tools are generally available on all five platforms, for custom tools only. The fare lookup is a custom tool, so it qualifies, and Claude's web search tool doesn't.

**Mina:** Is web search even there on every cloud?

**Theo:** Bedrock doesn't support it. The Claude API, Claude Platform on AWS, Vertex AI and Foundry do, but Vertex AI takes only the basic `web_search_20250305`, with no `_20260209` dynamic filtering. Foundry deployments Hosted on Azure are held to that basic version too.

**Mina:** And web fetch, for airline pages?

**Theo:** That one is on the Claude API, Claude Platform on AWS and Foundry, where Hosted on Azure means `web_fetch_20250910` only. Bedrock and Vertex AI customers need a different approach.

**Mina:** My last item is `eager_input_streaming`, which I set for the itinerary tool.

**Theo:** Fine-grained tool streaming is generally available on all five. On Bedrock the docs list that field for all models, but older deployments have returned a 400 on it: Opus 4.5/4.6, Sonnet 4.0/4.5 and Haiku 4.5. We should be able to switch the field off for those.